**Q: We put our Claude invite link on the onboarding wiki about four months ago, figuring it was permanent. New hires now say it's dead, and nobody touched the settings. What happened?**

It expired. Invite links for Claude Team and Enterprise organizations aren't permanent: each one expires automatically 90 days after it was created, and four months is past that point.

An admin (or a higher role) needs to regenerate the link before prospective members can join this way again. Regenerating creates a new link, so replace the old one on your wiki with it. The new link has the same 90-day lifespan, so expect to repeat this whenever it expires.